`max_resumes` and `should_resume` set the limits of `BetaAutoResumeMiddleware`, the Anthropic Ruby SDK's beta middleware that continues turns that stop early. `max_resumes` is the most times to resume one turn, and `should_resume` is called each time to decide. Pass one or both. A turn that reaches the limit is returned as it is. To use other limits for one call, add another instance through `request_options`; the last one added applies. To turn it off for one call, pass `resumption: {type: :disabled}`.

```ruby
client.beta.messages.create(
  model: "claude-sonnet-5-6",
  max_tokens: 1024,
  messages: [{role: :user, content: "Say hello there!"}],
  request_options: {middleware: [Anthropic::BetaAutoResumeMiddleware.new(max_resumes: 1)]}
)
```